A shop operations manager keeps the company's order and inventory numbers in Metabase. On Monday mornings she wants to ask Claude about those numbers in the same place where she drafts her weekly notes, and she wonders whether anything links the two.

The Claude Marketplace has a listing for Metabase at claude.com/marketplace/plugins/metabase. Its description reads "Query and explore your Metabase data". According to the listing, it lets a user search tables and metrics, explore field values, and construct or run queries against their data. That matches the manager's need, since her questions involve finding the right table, seeing what values a field holds, and running a query over it.

To start, she opens the Metabase listing and selects "Add to Claude", a link that opens in a new tab.